**Q: Where do I get the Zoom API key and secret for the scribe skill?**

They come from the Zoom developer portal, on the Build app credential page. That is the location given for Build-platform credentials in the scribe skill's environment-variable reference, part of the partner-built Zoom plugin in Anthropic's knowledge-work-plugins GitHub repository.

The Build-platform credentials are the two variables required for JWT (JSON Web Token) authentication. `ZOOM_API_KEY` is the issuer key used in the JWT `iss` claim, and `ZOOM_API_SECRET` is the signing secret for `HS256` JWT generation. Other values in the same reference come from elsewhere: AWS credentials from IAM or STS, S3 URIs from your own cloud storage path design, and the webhook URL from a public HTTPS endpoint you control.